tryAGI's community-built C# SDK for the Claude API used to be published on NuGet under the name `Anthropic`, in versions 3.X and below. It has since moved to a package of its own, `tryAGI.Anthropic`, and `Anthropic` at version 10 or later is now the official Anthropic C# SDK. A project that needs to keep the tryAGI client must update its package reference so that it names `tryAGI.Anthropic` in place of `Anthropic`.